# Troubleshooting Claude in a Slack workspace

## @Claude replies that the workspace isn't set up for Claude Tag

**Cause.** No organization has connected this Slack workspace to Claude Tag. Anyone who mentions or messages @Claude in such a workspace gets this reply. People who remember linking their own Claude account to chat with @Claude were using the earlier per-user Claude in Slack app, and that app is retired.

**Fix.** Have an admin set up Claude Tag. It is the current product for Claude in Slack, it is available on Team and Enterprise plans, and it provides one Claude identity for the team. An admin sets it up once, and that setup is how Claude comes to answer in the workspace.

## The Claude app is in one workspace but missing from another

**Cause.** At installation, a Slack admin deploys the Claude app either org-wide or to specific workspaces. A deployment to specific workspaces may have left this one out.

**Fix.** Extend the existing installation:

1. Open the Slack management workspace.
2. Go to **Integrations > Installed apps > Add to more workspaces**.
3. Turn on each workspace that should have the app.

Getting Claude to answer in a workspace is handled through Claude Tag setup, as in the first entry.

## It isn't clear whether the Claude app is connected

**Check.** The status is available without leaving Slack. Select **Claude** in the Slack sidebar and open the **Home** tab, which displays the connection details.